Junior doctors can meet cases they never practiced in medical school, and Bedirhan Keskin says that then "you end up practicing them on real patients in real time." Keskin, who lives in Istanbul and moved from medicine into software engineering, used Claude Managed Agents to make a gamified clinic where medical residents or junior doctors work through simulated real-life patient encounters. That tool, Medkit, earned him first place in the Built with Opus 4.7 hackathon.